**Q: Which Claude Code file controls what tools Claude may run? I also need a script to fire around tool calls and a few env vars set.**

All three belong in `settings.json`, which holds permissions, hooks, environment variables, and model defaults. The keys map to your needs like this:

- To allow or block specific tool calls, use `permissions` or `hooks`.
- To run a script before or after tool calls, use `hooks`.
- To set environment variables for the session, use `env`.

You can edit the file at project scope, as `.claude/settings.json` in the repository (meant to be committed), or at global scope, as `~/.claude/settings.json`. Your organization's managed settings, apart from some exceptions, and CLI flags such as `--settings` can override what you write there.